An event-ticketing startup hosts everything on AWS, and its Rust support bot should call Claude through Amazon Bedrock in `us-east-1`. The developer needs to know what to install and how to construct the client.

Two steps cover it in the Claude API Rust SDK (`anthropic` crate, in beta). First, enable the Cargo feature for Bedrock:

```bash
cargo add anthropic --features bedrock
```

Second, build the platform's own client from `anthropic::platforms`, setting the region on the builder:

```rust
let client = anthropic::platforms::bedrock_mantle::ClientBuilder::from_env()
    .region("us-east-1")
    .build()?;
```

`ClientBuilder::from_env()` finds the default AWS credentials, which is why it is the starting point. Note that the feature is named `bedrock` even though this example uses the `bedrock_mantle` module. Check the model before settling on the module: those offered only on `bedrock-runtime`, Claude Opus 5.6 among them, need the `bedrock` module instead.